A property manager has taken over an office building and inherited a tenant's lease that he has never read. By Monday he needs to know who signed it, what space it covers, how the rent rises, and what happens if the tenant stays past the end date.

With CREparser Lease Abstraction, a connector in the Claude marketplace, he attaches the lease and gets a lease abstract, meaning a summary of its terms. The listing names what the abstract covers: parties, premises, rent and escalations, expenses, deposit, renewal, termination, assignment, holdover and more. His four questions fall under those headings. The signers are the parties, the space is the premises, the increases are the escalations, and staying on after the term ends is holdover. Each term in the abstract is linked to its highlighted clause in the lease.